An event planner's developer sketches a form for the middle of a tool call: the organiser's email, an event date, and a list of guests, each with a name and a meal choice. He wants to know which parts the client's built-in form can show.

That form comes from MCP (Model Context Protocol) elicitation, whose schemas are deliberately limited, as the `build-mcp-server` skill in Anthropic's `mcp-server-dev` plugin explains. Objects must be flat, with no nesting and no arrays of objects. Properties must be primitives: `string`, `number`, `integer`, `boolean` or `enum`. String formats are limited to `email`, `uri`, `date` and `date-time`. The `title` and `description` on each property become the form labels. The email and date fit, but the guest list is an array of objects and does not. The skill treats data that doesn't fit as the signal to escalate to a widget.